`com.anthropic` is the group ID, and `anthropic-java` the artifact ID, under which Anthropic publishes its Java SDK for the Claude API. The coordinates are shared by both build tools. Version 3.27.0 in Gradle:

```kotlin
implementation("com.anthropic:anthropic-java:3.27.0")
```

The equivalent declaration in Maven:

```xml
<dependency>
    <groupId>com.anthropic</groupId>
    <artifactId>anthropic-java</artifactId>
    <version>3.27.0</version>
</dependency>
```

Once declared, the dependency lets Java code create a client and send requests to Claude. It needs Java 8 or later.